`claude_plugin_downloaded` records, in the Claude Compliance API feed (`GET /v1/compliance/activities`), that the archive of the plugin version a member was served was downloaded to install or update the plugin. The destination is Claude in the browser, the Claude desktop app, Claude Code, or a cloud session. It is written as `user_action` for an explicit install, update or download, and as `first_delivery` for the fetch that creates the member's install record. That fetch can be a background sync of a plugin distributed to them, or their own first install, which carries both records.